**Q: I hand-listed some fields of a generated type in the Anthropic TypeScript SDK and added what reviewers call a "tripwire". The test suite will fail if the spec later adds a field, right?**

No, the test runner doesn't enforce it. The CLAUDE.md of `anthropic-sdk-typescript` says tripwires are enforced by `tsc` through `./scripts/lint`, so the lint script is where the failure appears.

A tripwire is code that stops compiling when the spec changes the generated type without the hand-written list. Adding one was the right move if a missed member would cause a bug: the file lists hand-listing generated fields in that situation, with no tripwire, among its common mistakes. Run `./scripts/lint` to see whether your list and the generated type still agree.